**Q: My request uses `output_config.format`. After a refusal, can the fallback model pick up from the partial answer and still redeem the credit?**

No. In the fallback credit beta on Claude Platform (`fallback-credit-2026-07-01`), the appended-assistant retry form, in which you add the refusal's partial response as an assistant message, isn't available when the request set `output_config.format`. A forced `tool_choice` of `any` or `tool` rules it out too. Either case returns a 400 that starts with:

```text
fallback_credit_token: the appended-assistant retry form is not available
```

Resend the original request body, with the token and without the appended assistant message. If server tools also ran before the refusal, that form is rejected as well, and the token should be discarded.